Claude Tag, Anthropic's beta product that brings Claude into Slack as a teammate, leaves it to admins to decide where it works and what it can reach. It can be off by default and enabled only in approved channels, with direct messages (DMs) disabled and connectors scoped per channel. Anthropic's September 14, 2026 article on healthcare use presents these controls as the way teams can keep Claude Tag out of channels and systems that hold protected health information (PHI).